**Briefing: Anthropic's Position on AI and COBOL Modernization**

**What is at stake.** Anthropic's article "COBOL Modernization with AI: Breaking the Cost Barrier" puts COBOL's share of US ATM transactions at an estimated 95%. It also reports that hundreds of billions of lines of COBOL run in production daily, behind critical finance, airline and government systems.

**The argument.** Modernizing legacy code stalled for years, in Anthropic's account, because it cost more to understand the code than to rewrite it. The company argues that AI reverses that relationship and claims that work once measured in years can be finished in quarters.

**The tool.** Claude Code is Anthropic's agentic coding tool. Anthropic says it can automate exploration and analysis, the phases that consume most of the effort in a COBOL modernization. The company lists four capabilities:

1. It can map dependencies across thousands of lines of code.
2. It can document workflows that nobody remembers.
3. It can identify risks that human analysts would need months to surface.
4. It can give teams the insights they need to make informed decisions.

**The recommended first move.** Anthropic advises beginning with a single component or workflow that has clear boundaries and moderate complexity. The team analyzes and documents it with AI, plans the modernization with its engineers, implements incrementally with testing at each step, and validates carefully. According to Anthropic, a first project of this kind builds organizational confidence and surfaces the adjustments that the organization's own systems need. The company says the approach works for COBOL systems of any size.